**How to Parse a `.local.md` Settings File in Bash**

Claude Code plugins that follow the `.claude/plugin-name.local.md` pattern store configuration in YAML frontmatter (the lines between two `---` markers) and longer text, such as a task or prompt, in the markdown body. The steps below come from the hook scripts of two production plugins, multi-agent-swarm and ralph-loop. Both are analyzed in `real-world-examples.md`, a reference file of the plugin-settings skill in the plugin-dev toolkit, found in the anthropics/claude-plugins-official repository on GitHub.

**1. Isolate the frontmatter.** Both plugins use this `sed` expression, which selects the range between the markers, deletes the marker lines and prints the rest.

```bash
FRONTMATTER=$(sed -n '/^---$/,/^---$/{ /^---$/d; p; }' "$SWARM_STATE_FILE")
```

**2. Read one field.** Filter for the line that begins with the key, then remove the key and the spaces after it. The ralph-loop script reads its counter this way.

```bash
ITERATION=$(echo "$FRONTMATTER" | grep '^iteration:' | sed 's/iteration: *//')
```

**3. Strip quotes from string fields.** Add a final `sed` stage that removes surrounding double quotes, as multi-agent-swarm does for the agent's name.

```bash
AGENT_NAME=$(echo "$FRONTMATTER" | grep '^agent_name:' | sed 's/agent_name: *//' | sed 's/^"\(.*\)"$/\1/')
```

**4. Extract the body.** The ralph-loop script `hooks/stop-hook.sh` uses the body as the next prompt. Its `awk` program counts `---` lines and prints the text that follows the second one.

```bash
PROMPT_TEXT=$(awk '/^---$/{i++; next} i>=2' "$RALPH_STATE_FILE")
```

In these commands, `SWARM_STATE_FILE` is `.claude/multi-agent-swarm.local.md` and `RALPH_STATE_FILE` is `.claude/ralph-loop.local.md`.